**Q: Stock comp gets its own line on the income statement in Anthropic's financial-statements skill, doesn't it?**

It doesn't. The finance plugin's financial-statements skill says to classify stock-based compensation (SBC) within the functional expense categories, namely R&D, S&M and G&A, with total SBC disclosed in the notes. Restructuring charges are handled differently: the skill says to present them separately if material, or to include them in operating expenses with note disclosure. Its income statement presentation considerations also cover non-GAAP measures, which the skill describes as common in earnings releases. If they are presented, they should be clearly labeled and reconciled to GAAP.